**Domains, Competitors and Backlinks: Three Kinds of Research in the Ubersuggest Plugin**

The Ubersuggest plugin for Claude, available in the Claude marketplace, offers three features that all concern websites but answer different questions. The table compares them as the plugin's listing describes them.

| Feature | What it provides | Related tools |
|---|---|---|
| Domain analysis | Traffic estimates, domain authority, ranking keywords (organic and paid), top pages, top countries, estimated traffic value | `domain_overview`, `domain_keywords`, `domain_top_pages`, `domain_top_countries` |
| Competitor research | Organic competitors, keyword overlap, the pages driving competitors' traffic | `competitors` |
| Backlinks | Backlink and referring-domain data, anchor texts, backlink overview metrics, backlink opportunities from competitors | `backlinks`, `backlinks_overview`, `linking_domains`, `anchor_texts`, `backlink_opportunity` |

Domain analysis describes a site. It covers keywords from both organic results, which are unpaid, and paid results, and it identifies the site's top pages and top countries.

Competitor research is comparative. The plugin finds organic competitors, compares the overlap between keywords, and uncovers which pages bring those competitors their traffic.

The backlink features look at links instead of keywords. A backlink is a link from another site, a referring domain is the site that the link comes from, and anchor text is the clickable wording of the link. Competitors appear here as well, because the backlink opportunities that the plugin reports are drawn from competitors.